**The lemlist plugin in the Claude marketplace**

lemlist has a listing among the plugins in the Claude marketplace on claude.com, at claude.com/marketplace/plugins/lemlist. The page carries the tagline "AI agents find signals, enrich leads, enable outreach" and offers an "Add to Claude" option, which opens in a new tab.

The listing describes the plugin's purpose in one sentence: "Manage lemlist campaigns, search leads, analyze performance - all through natural conversation." Three activities are named there, which are campaign management, lead search and performance analysis. According to the listing, a user carries out all three by conversing in ordinary language.

Below the description, under the heading "Tools", the listing names ten tools in alphabetical order:

1. `create_campaign_with_sequence`
2. `get_campaign_details`
3. `get_campaign_sequences`
4. `get_inbox_conversations`
5. `get_lemleads_filters`
6. `get_settings`
7. `lemleads_search`
8. `load_skill`
9. `push_leads_to_contacts`
10. `search_help_center`

Five of the ten names begin with `get_`: those for campaign details, campaign sequences, inbox conversations, lemleads filters and settings. Two names contain the word "search", namely `lemleads_search` and `search_help_center`. The other three open with the verbs "create", "load" and "push", in `create_campaign_with_sequence`, `load_skill` and `push_leads_to_contacts`.